Deep in a Slack thread about a failing build, a backend developer named Owen wants Claude to join the discussion. He types the invite command in his thread reply, and Slack answers: "/invite is not supported in threads. Sorry!"

The command was right and the place was wrong. To bring Claude Tag, which answers `@Claude` mentions in Slack, into a channel, Owen has to use the channel's main message box, because Slack rejects `/invite` inside threads:

```
/invite @Claude
```

When it works, Slack posts "Claude was added to #channel", or says that Claude "is already in this channel". Either message confirms that Claude is a member. Owen can then mention `@Claude` again, and if Claude Tag is turned on for that channel, Claude reacts and replies.